**Q: My agent-sdk-workshop breakout has a twist the agent is supposed to catch. I described it in the README, so that covers it, right?**

Not fully. The README should explain the twist, but it must also be encoded in the mock data. In Anthropic's agent-sdk-workshop repository, a breakout is an agent for one use case, and its edge case is the judgment test where the obvious move is wrong. The evidence for that test belongs in the JSON files in the breakout's `data/` directory.

Suppose your test is "account looks healthy but sponsor left." The sponsor's departure then has to be findable in the interaction history. If you copied your data from another breakout, add this evidence when you tailor the content to your scenario.